A bookkeeper asked Helena, a self-employed software developer, to get her business tax number recorded on each new subscription at the time of purchase. Helena's next purchase is Claude Pro, and she wants the exact order of steps.

Signup for a paid Claude subscription (Pro, Max, or Ultra) can take a Tax or VAT ID directly, depending on the subscriber's location. VAT stands for value-added tax. The steps are:

1. Enter the address information during the sign-up process.
2. Look for the optional Tax or VAT ID field, which appears if the address is eligible for tax purposes.
3. Type the ID into that field.
4. Continue with the signup, which can proceed if the ID was entered correctly.

The address comes first because the field depends on it. If Helena's address is not eligible, she will not be shown a place to enter the number.